**Running a whole multi-feature agent with one call**

To exercise memory, a slash command, a subagent, hooks and an output style together, the Claude Cookbook's chief of staff example (Claude Agent SDK, Python, September 12, 2025) needs only a prompt and a style name. The system prompt, max turns, allowed tools and working directory are already fixed in the project's agent module. The prompt opens with `/budget-impact`, a custom slash command that expands into a full prompt, and asks about hiring 3 senior engineers. The entry point that accepts it is `send_query`, from `chief_of_staff_agent.agent`:

```python
result, messages = await send_query(
    "/budget-impact hiring 3 senior engineers. Save your insights by updating the 'hiring_decision.md' file in /output_reports or creating a new file there",
    output_style="executive",
)
```